A university lab has finished a summer project, and Grace, the department's systems administrator, is tidying up. The machine identity that the lab's scripts run under is still linked to the project's workspace, and she wants to undo that one link.

Among the Claude API's organization endpoints, "Remove Workspace From Service Account" does this:

```
DELETE /v1/organizations/service_accounts/{service_account_id}/workspaces/{workspace_id}
```

Grace needs two identifiers. `{service_account_id}` names the service account, and `{workspace_id}` at the end of the path names the workspace to remove from it. The add and list endpoints stop at `/workspaces` and have only the first of these in their path.

For authentication, the request has to carry an OAuth access token scoped to `org:admin`. Admin API keys are not accepted for this `DELETE` call.